Answering every question in JSON is the behavior that the Claude Cookbook uses to demonstrate finetuning on Amazon Bedrock. Its August 2024 tutorial, titled for Claude 3 Haiku, supplies ready-made training data for this purpose, and the demo uploads that data to S3 for the finetuning job. The data is stored as JSONL, meaning one JSON object per line. The tutorial labels this sample "JSON Mode", and its path is `datasets/json_mode_dataset.jsonl`.